**Our finance team has its own definition of revenue. Am I right that with Millentic I can teach Claude that definition and it carries over to later chats?**

Yes, that matches what the Millentic listing in the Claude marketplace says. According to the listing, when working through the Millentic connector Claude remembers the business rules you teach it, and "what counts as revenue" is the very example it gives. The stated purpose is that answers stay consistent across conversations. The claim concerns rules that the user has taught, so the definition of revenue comes from your team, and the listing describes this as part of using Claude with the Millentic connector.